Two awkward outcomes of a client-run tool get fixed wording in the TypeScript reference loop for Claude Managed Agents (beta). A tool that returns an empty string is reported as `"(no output)"`, and one that throws is caught and reported with `is_error: true`:

```typescript
try {
  text = await callTool(call.name, call.input, signal);
} catch (error) {
  text = `Tool failed: ${error}`;
  isError = true;
}
```

Here `callTool` is the application's function for executing the tool. The text goes into `content` as `[{ type: "text", text }]`, the call's ID goes into `custom_tool_use_id`, and the event carrying them is `user.custom_tool_result`.